# Three gaps, three treatments: missing information in an NCR

A nonconformance report (NCR) records that something did not meet its requirement. The NCR contract in Anthropic's claude-for-manufacturing plugin, which sits between the `ncr-writeup` and `root-cause-capa` skills, handles three kinds of missing information differently.

| What is missing | What the NCR records | What is ruled out |
|---|---|---|
| The count of parts found | `qty_found` is null, and `qty_found_reason` says what the record holds instead | A number filled in |
| The requirement | `requirement_not_locatable: true`, a null `requirement_cited`, and a blocking flag on the NCR | An invented or asserted requirement |
| Complete traceability | A wider scope that says why it widened | A scope narrowed to make the number look better |

The first two gaps produce a null with a companion field. For the count, the companion is an explanation, required whenever `qty_found` is null. For the requirement, the companion is a flag, used only when the requirement genuinely cannot be located, and the contract calls the blocked NCR a complete and honest outcome.

The third gap never yields a null, because `qty_suspect` is a required number. It holds the scope of suspect parts rather than just those found. Beside it, `traceability_complete` is required, and so is `scope_basis`, whose five values are `single_part`, `lot`, `production_run`, `production_window` and `widened_incomplete_traceability`.

Even a widened figure may be only what can be counted, with more work orders, lots or shipments possibly involved and no known upper bound. The NCR then sets `qty_suspect_is_minimum` to true, and the number carries "at least" wherever it is printed.